Claude Haiku 5.5 is the model to consider starting with on Claude Platform when the need is the lowest latency and price. Its example use cases are real-time applications, high-volume intelligent processing, cost-sensitive deployments that need strong reasoning, and subagent tasks, such as work handed off by another agent.